The Claude API is the product surface on which Agent Skills get no network at all. A Skill used there cannot make external API calls and cannot access the internet. Because a Skill packages instructions together with optional scripts, the restriction matters for any script that expects to contact a remote service, such as one that looks up exchange rates from a web API. Such a step has no connection available when the Skill runs through the Claude API, so the Skill has to be planned to work without it.